**Starting audio even when video fails**

If starting video throws an error in the Zoom plugin's Session Join Pattern, the app logs it and still goes on to `await stream.startAudio()`, because the two operations are wrapped in separate try/catch blocks. The video block comes first: it awaits `stream.startVideo()`, calls `stream.attachVideo(currentUser.userId, VideoQuality.Video_360P)` for the self view and appends the resulting element to the `my-video` container. This web Zoom Video SDK logic runs after the join, in the example's `startMedia()` function.

```javascript
// Start audio
try {
  await stream.startAudio();
  console.log('Audio started');
} catch (error) {
  console.error('Failed to start audio:', error);
}
```